**Finding out which custom sequence ended a response**

A request to the beta Claude Messages API can list several custom `stop_sequences`, so a client may need to know whether one ended the response and which one. Suppose the model generated a custom sequence `END`. The response would include:

```json
"stop_reason": "stop_sequence",
"stop_sequence": "END"
```

The first field confirms that a custom sequence caused the stop. The specific string is given by the second, the `stop_sequence` field.